`external_storage.retrieve`, found under `client.beta.organization` in the Anthropic Python SDK, gets one Amazon S3 storage destination (a customer-owned bucket) for Enterprise Frontier Safeguards, which is in beta. It takes the destination's ID, and the returned object carries the status in `status.type`. This is an Admin API request, and it uses the same credentials as the setup of customer-owned storage.

```python
client = anthropic.Anthropic()

storage = client.beta.organization.external_storage.retrieve(
    "estrg_01SDCCSbTxrXDpWc1phhtcfK"
)

print(f"status: {storage.status.type}")
```